Later workflow steps that need the results of a Claude Security scan should treat the report's files as data to read. Running anything from the folders that match `$RUNNER_TEMP/claude-security-*` goes against the guidance for the Claude Security GitHub Action. As for location, the report is kept on the runner that performed the scan, and its path is `$RUNNER_TEMP/claude-security-out/reports/`.